**The `agent` argument of `client.beta.sessions.update`**

The `agent` argument of `client.beta.sessions.update` in the Python SDK carries the new `tools` and `mcp_servers` arrays for a Claude Managed Agents (beta) session. Each array fully replaces the old one, and the session must be `idle` with no workflow run open. Below, the `mcp_toolset` entry points to its server through `mcp_server_name`, which matches the server's `name`, `"linear"`.

```python
client.beta.sessions.update(
    session.id,
    agent={
        "tools": [
            {"type": "agent_toolset_20260401"},
            {"type": "mcp_toolset", "mcp_server_name": "linear"},
        ],
        "mcp_servers": [
            {"type": "url", "name": "linear", "url": "https://mcp.linear.app/sse"}
        ],
    },
)
```